**Q: The vendor's contract only links to its data processing agreement. So the commercial-legal review will mark the DPA as missing, right?**

No. The `vendor-agreement-review` skill in Anthropic's commercial-legal plugin treats a DPA incorporated by reference, with wording such as "available at [URL]" or "as set forth at [URL]", as part of the contract, even though the reviewer doesn't have it in front of them. Claude is told to note this explicitly in two places: the Step 1 Orient table and the review memo. It is also told not to proceed silently as if the DPA were absent. The skill's reasoning is: "A missing DPA and an unread DPA are different gaps — label them differently."